**We got our Zoom Probe SDK diagnostics running, and a teammate says the teardown code is optional polish we can skip. Is that safe?**

Not according to the Probe SDK validation notes in the partner-built Zoom plugin for Claude, published in the anthropics/knowledge-work-plugins repository. Those notes state: "Cleanup and stream lifecycle methods are critical for stable page behavior." The statement appears among the lifecycle and architecture patterns that the plugin confirmed against the `zoom/probesdk-web` sample, alongside `Prober` initialization and staged diagnostics. By that account, cleanup and the handling of streams over their lifetime belong in the core of a Zoom Probe SDK integration, because the stability of the page depends on them.